**Does the connection ID survive when I add `offline_access`?**

*We're starting to run agents in a sandbox with each customer's own token, so we want refresh tokens for customers who are already linked. Can my database keep their connection IDs as they are?*

No, plan to overwrite them. In Linked billing (beta), a refresh token gets new access tokens without asking the customer again, and adding one for a linked customer takes three steps:

1. Turn on **Offline access** on the app's **Permissions** tab.
2. Have the customer approve again for `billing:attribution offline_access`. This is the same approval as the first time, with their existing user profile and no unlinking.
3. Replace the stored connection ID with the new one that the code exchange returns.